A price target, a BUY/HOLD/SELL recommendation, and finished discounted cash flow (DCF) and comparable companies analyses must all be in place from Task 3 before an initiation report is assembled. From Task 2, the financial model has to open and hold five years of projections along with Bull, Base and Bear scenarios. Both sets of conditions belong to the pre-start checklist for Task 5, Report Assembly, in the initiating-coverage equity research skill of the anthropics/financial-services repository.